**FAQ: an end customer closed their account, so what happens to their user profile?**

On Claude Platform, a user profile is a record with a `uprof_` ID that your organization creates for one end customer and sends on that customer's inference requests.

*When is deleting it appropriate?* There are two occasions: the end customer closes their account, or they ask you to erase their data.

*Which step comes first for a customer who is leaving?* Stop sending the user profile's ID on their requests. Delete the user profile only after that.

*How is the delete sent?* Call `DELETE /v1/user_profiles/{id}`, or use the Python SDK:

```python
client = anthropic.Anthropic()

deleted = client.user_profiles.delete(profile_id)

print(deleted.id)
```

The response repeats the ID and carries `"type": "user_profile_deleted"`.

*Can I bring the profile back if the customer returns?* No. A delete can't be undone.

*Is everything about the customer gone afterward?* The user profile and the details you supplied, including `name`, `external_user_details` and `metadata`, are gone. The trust and safety records that Anthropic keeps about that user profile ID remain. So do your workspaces and the data stored in them, such as files and message batch results.

*The delete returned a server error. Did it work?* Retry it. A `404` on the retry tells you the first attempt went through.

*Why did a request with the deleted ID still succeed two minutes later?* Inference requests that carry a deleted ID can keep succeeding for up to about 10 minutes, although the user profile endpoints return `404` for that ID after the delete. Past that window, the platforms that check the ID on every request reject such requests with a `400`. Stop sending the deleted ID on every platform.